**What format does the schedule take for a Managed Agents deployment? I've got a Quartz-style string with seconds in it.**

A string with a seconds field won't match the format. In Claude Managed Agents (beta), a scheduled deployment starts agent sessions on a recurring schedule, and its `schedule.expression` is standard POSIX cron with five fields: `minute hour day-of-month month day-of-week`. The finest granularity is one minute. The companion field, `schedule.timezone`, takes an IANA timezone identifier such as `"America/Los_Angeles"`. A schedule for Fridays at 8 PM Los Angeles time looks like this:

```json
{
  "type": "cron",
  "expression": "0 20 * * 5",
  "timezone": "America/Los_Angeles"
}
```

If you're unsure of an expression, the Claude Console can generate and validate it for you.